**What a Rust program needs to send a raw schema to Claude**

A Rust program that asks Claude for schema-conforming JSON (structured outputs) needs a client, a user message, a model, a schema wrapper, an output config and request parameters. In the Claude Rust SDK the client type is `anthropic::Client`, created with `Client::from_env()?`. The other five types come from `anthropic::types::messages`, and the request goes out with `client.messages().create(params).await?`.

```rust
use anthropic::{
    Client,
    types::messages::{JsonOutputFormat, MessageCreateParams, MessageParam, Model, OutputConfig},
};
use serde_json::json;

#[tokio::main]
async fn main() -> anthropic::Result<()> {
    let client = Client::from_env()?;
    let format = JsonOutputFormat::new(json!({
        "type": "object",
        "properties": { "name": { "type": "string" } },
        "required": ["name"],
        "additionalProperties": false,
    }));
    let params = MessageCreateParams::builder()
        .model(Model::ClaudeOpus5_6)
        .max_tokens(1024)
        .messages([MessageParam::user("Extract the name: John Smith wants a demo.")])
        .output_config(OutputConfig::new().format(format))
        .build();
    let response = client.messages().create(params).await?;
    Ok(())
}
```